**Does tool-result clearing mess with prompt caching?**

Yes. Each time the Claude API's `clear_tool_uses_20250919` edit fires (a beta feature, enabled with `context-management-2025-06-27`), it replaces older tool results with placeholders, and this invalidates cached prompt prefixes. You pay cache write costs on every firing.

Subsequent requests can reuse the newly cached prefix, so the cache becomes useful again after the rewrite. To make each invalidation worth its cost, have every firing remove a meaningful amount of context. The `clear_at_least` parameter exists for this, setting the minimum number of tokens cleared each time. The `context_management.applied_edits` field in the response reports how many tokens a firing freed.